Every time Claude Code runs a test for Daniel, a biology researcher, he has to remind Claude to activate his Python virtual environment first. His workaround is asking Claude to prefix each command with the activation line.

The `CLAUDE_ENV_FILE` environment variable replaces that habit. It holds the path to a shell script, and Claude Code runs the script's contents before each Bash command in the same shell process. Anything the script exports is visible to the command that follows, which makes it suitable for persisting virtualenv or conda activation across commands.

```bash
echo 'source /home/daniel/project/.venv/bin/activate' > /home/daniel/claude-env.sh
export CLAUDE_ENV_FILE=/home/daniel/claude-env.sh
claude
```

In Claude Code v2.1.296 or later, PowerShell commands receive the file's variables too, but only under certain conditions, so a teammate working in PowerShell should not assume it always applies.